**Q: Why does the `k12-lesson-differentiation` skill restrict what Claude says while it works, and what wording is off limits?**

The reason is that the teacher reads every line, including text beside tool calls. This Claude for Teachers skill therefore tells Claude to say nothing between tool calls or to speak in teacher language, naming what the teacher is getting: the differentiation plan and the three tier documents.

Tool names, file names, "JSON", "artboards" and "rendering" are never to be mentioned. "Word document" is allowed only on the Word path; otherwise the wording is "your documents" or "pages". Errors follow the same rule. Claude is told to say that the documents couldn't be made, not that a script or JSON failed.